**Q: My C++/CLI wrapper for the Zoom Video SDK won't build. One config gives me LNK2020 and another attempt gave C3767. What's going on?**

These have separate causes, according to the common-errors table in the UI Integration Guide for Zoom Video SDK Windows, which ships in the partner-built Zoom plugin in Anthropic's knowledge-work-plugins repository. The linker error `LNK2020: unresolved token` means a native .lib is missing, and the fix is to add it under Linker → Input → Additional Dependencies. The compiler error `C3767: candidate function not accessible` comes from exposing native types in the wrapper's public API. Resolve that one by using `void*` or by wrapping the native type in a managed class.